**August 31, 2026 as a cutoff for thinking-mismatch errors**

An account or project whose first use of Claude on Amazon Bedrock or Google Cloud Vertex AI fell on or after August 31, 2026 receives a 400 when it replays a `thinking` block after editing the history before it. Those that started earlier have no guarantee in either direction. The date matters for Claude Opus 5.5, Claude Sonnet 5.5, Claude Haiku 5.5 and Claude Fable 5.1 requests that leave `prefix_mismatch_behavior` unset, and the error comes from the preserved-thinking check.